Devon, a backend engineer at an events company, has a habit of starting every function with lines that check whether each argument has the right type. While building a Model Context Protocol (MCP) server for Claude, he begins pasting those checks into every tool.

With version 1 of the MCP Python SDK, Python type hints on tool parameters provide automatic parameter validation. He declares the type in the function signature, next to the parameter's description:

```python
@mcp.tool(
    name="read_doc_contents",
    description="Read the contents of a document and return it as a string."
)
def read_document(
    doc_id: str = Field(description="Id of the document to read")
):
    return docs[doc_id]
```

Here `doc_id: str` is the type hint, `Field` comes from `pydantic`, `mcp` is a `FastMCP` server and `docs` is a dictionary of document contents. Devon installs `"mcp[cli]<2"` to stay on version 1, where `FastMCP` can be imported.